# Decision guide: managed settings on Windows devices, with or without WSL

An agency connecting Claude Code to Claude for Government (early access) gives each device managed settings, the administrator-controlled JSON that sends users to the agency's sign-in. On Windows there are three choices to make.

**File or registry?** Both work. The file belongs at `C:\Program Files\ClaudeCode\managed-settings.json`. The machine policy is a `REG_SZ` value called `Settings` under `HKLM\SOFTWARE\Policies\ClaudeCode`, and its data is the whole JSON document. Settle on one of the two for any given device. A per-user registry entry is not a third option, because a value under `HKEY_CURRENT_USER` leaves gateway sign-in off.

**Do users run Claude Code inside Windows Subsystem for Linux (WSL)?** If so, decide where its settings come from.

- *Inside each distribution.* Claude Code in WSL reads `/etc/claude-code/managed-settings.json`, the same path as on Linux, where placing the file requires root. The path is read inside each distribution.
- *From Windows.* Add one key to the machine-level Windows policy or file, next to the others. Claude Code in WSL then reads the Windows settings first, and the distribution needs no file.

This excerpt shows the added key and omits the required `env` block:

```json
{
  "forceLoginMethod": "gateway",
  "forceLoginGatewayUrl": "https://<claude-for-government-host>/gateway-api",
  "wslInheritsWindowsSettings": true
}
```

**How and when to deliver?** Use your device management system wherever possible. Schedule delivery ahead of users' first start of Claude Code, so that the **Cloud gateway** screen, the single sign-in option these settings produce, is what opens on first launch.